**Answering a quick tool call**

Some tools return their output immediately, such as a `list_packages` tool that lists the packages in a repository. An application on the Claude Messages API has no background work to track for a call like that. It finds the call in Claude's response, runs the tool and sends the output back. The call arrives as a `tool_use` block, and the answer is formatted as a `tool_result` block, whose `tool_use_id` field says which call it belongs to. In the Anthropic Python SDK, the type for that answer is imported as follows:

```python
from anthropic.types import ToolResultBlockParam
```